A CAD designer supporting the quoting desk sees two warnings on different jobs. One says the check on the model's document came back with foreign geometry; the other says the check never ran. He wants to know whether both jobs are stuck.

Only the first is. The claude-for-manufacturing plugin's geometry estimate, which describes a part for pricing, records this check in `document_integrity.result`, and the `quote-build` skill treats the two values differently. A result of `foreign_geometry` blocks: the design step failed, and no hours are derived from that model. A result of `not_checked` only degrades. Hours may be derived after Gate 3, where the estimator rules on the estimate, and the internal sheet says that the integrity check did not run.